**`/output-style <style>` and `/config outputStyle=<style>` need local settings**

Both Claude Code commands save the chosen output style to `.claude/settings.local.json`. A session whose setting sources exclude `local` never reads that file back, so Claude Code refuses the switch instead of writing a setting with no effect. Examples are an Agent SDK session whose `settingSources` leaves out `"local"` and a CLI session started with a `--setting-sources` value that leaves out `local`. The refusal reads:

```text
Output styles are saved to local settings (.claude/settings.local.json), which this session doesn't load, so the style can't be changed here.
```